**UI specification: an activity panel for Claude code execution sessions**

This panel shows end users what happens while Claude works with the Claude API code execution tool. It covers file operations from the `text_editor_code_execution` sub-tool, tool errors and paused turns.

*File rows.* The panel chooses a layout from the `type` of the result content.

| Result type | What the row shows |
| --- | --- |
| `text_editor_code_execution_view_result` | The `content`, a label from `file_type`, and a position built from `start_line`, `num_lines` and `total_lines` |
| `text_editor_code_execution_create_result` | "Existing file" when `is_file_update` is true, "New file" when it is false |
| `text_editor_code_execution_str_replace_result` | The diff in `lines`, located by `old_start`, `old_lines`, `new_start` and `new_lines` |

*Error rows.* Any sub-tool, whether bash or the text editor, can return these `error_code` values, so each gets one shared message.

| Code | Message |
| --- | --- |
| `unavailable` | The tool is temporarily unavailable. |
| `execution_time_exceeded` | This step exceeded the maximum execution time. |
| `invalid_tool_input` | The tool was given invalid parameters. |
| `too_many_requests` | The rate limit for tool usage was exceeded. |

*Paused state.* A stop reason of `pause_turn` means that the API paused a long-running turn, so the panel displays "Still working" and doesn't mark the task finished. The backend returns the response as-is in a new request so that Claude can continue. That request must include the response's container ID in the `container` parameter. If the ID is omitted, the turn resumes in a new container, and the files listed in earlier rows are lost.